**Required files for Step 4 of the clinical-trial-protocol skill**

Step 4 of the clinical-trial-protocol skill, in Anthropic's life-sciences repository, lists six prerequisite files:

- `waypoints/intervention_metadata.json`, which must contain the `protocol_template` field from Step 2
- `waypoints/01_clinical_research_summary.json`
- `waypoints/02_protocol_foundation.md`, holding Sections 1-5 from Step 2
- `waypoints/03_protocol_intervention.md`, holding Sections 6-7 from Step 3
- `waypoints/02_protocol_metadata.json`, which must show `step_3_status: "completed"`
- `scripts/sample_size_calculator.py`, used for the sample size calculation

With these in place, the step goes on to write Sections 8-11 of the protocol.